**Questions and answers on troubleshooting Zoom RTMS**

*Where does this advice come from?*
The RTMS skill of the Zoom Plugin, a partner-built Claude plugin in the GitHub repository anthropics/knowledge-work-plugins, contains a troubleshooting guide for Zoom RTMS.

*Which symptoms do its quick diagnostics cover?*
There are five. A failed connection points to an invalid signature, so signature generation is checked. Duplicate connections point to a slow webhook response and are fixed by responding 200 immediately. Receiving no data suggests a wrong media type in the `media_type` bitmask. A closing connection suggests a missing heartbeat, fixed by responding to `msg_type` 12. A segmentation fault suggests old Node.js and calls for an upgrade to 20.3.0+.

*Why does `VIDEO_SINGLE_INDIVIDUAL_STREAM` deliver no video on its own?*
That individual video mode needs a participant subscription. The app has to subscribe to `PARTICIPANT_VIDEO_ON` / `PARTICIPANT_VIDEO_OFF` and send `VIDEO_SUBSCRIPTION_REQ` naming a live `user_id`.

*What happens when a second participant is requested?*
The new request takes the place of the previous participant stream.

*Why does transcription take time to stabilize?*
Language Identification (LID) is enabled, and RTMS is auto-detecting or auto-switching languages. An app that wants a fixed language sets a source language and disables LID, as in this English setup:

```javascript
transcript: {
  content_type: 5,
  src_language: 9,   // English
  enable_lid: false  // Fixed language, no auto-switch
}
```

*Which numbers select other languages?*
Besides 9 for English, `src_language` accepts 4 for Chinese (Simplified), 20 for Japanese, 21 for Korean and 28 for Spanish. These five IDs are only part of the full list.